**One setting for all built-in tools?**

*Do I really need to configure bash, edit, read, write and the rest one at a time to make my Managed Agents agent ask before it acts?*

No. The built-in toolset `agent_toolset_20260401` has a `default_config` that applies to every tool in the set. Its `permission_policy` is the default rule for whether tool calls are auto-approved or require confirmation, and its `enabled` flag, true when unspecified, says whether tools are available to Claude by default.

```json
{
  "type": "agent_toolset_20260401",
  "default_config": {
    "enabled": true,
    "permission_policy": {"type": "always_ask"}
  }
}
```

With `always_ask`, calls require user confirmation before they execute. Per-tool overrides go in the toolset's `configs` array. All of this is sent in the `tools` array of `POST /v1/agents` on the Claude API, a beta endpoint needing the `managed-agents-2026-04-01` header value.